Writing a script that reacts to incoming email in the email-agent demo of anthropics/claude-agent-sdk-demos involves two parts: a description of the listener and the code that runs on the message. The demo's UI State and Components Specification puts both in one TypeScript file, for example `agent/custom_scripts/listeners/finance-email-tracker.ts`. The descriptive part is exported as `config: ListenerConfig`, and the logic as an async `handler(email: Email, context: ListenerContext): Promise<ListenerResult>`. The file imports these types from `'../types'`.

```typescript
export async function handler(
  email: Email,
  context: ListenerContext
): Promise<ListenerResult> {
  return { executed: false, reason: 'Nothing to do' };
}
```